**Q: I followed the `first-mod` tutorial for Claude Code, but `/tally` isn't in the command list. I'm guessing my handler's output text is broken?**

The text isn't the place to look. When `/tally` is missing from the command list, the mod's hooks module didn't load. The hooks module is the JavaScript or TypeScript entry file of a mod (a kind of Claude Code plugin), and in `first-mod` it is `hooks/register.js`. Its `session.start` hook is what adds the command, by calling `$.command.register`.

For the module to load, `hooks/hooks.json` gives its path, relative to `hooks.json`, under the `modules` key:

```json
{
  "description": "The first-mod hooks module",
  "modules": ["./register.js"]
}
```

The file exports `register`, and you start the session with `claude --plugin-dir ./first-mod`. Run `claude --version` as well, since you should be on Claude Code v2.1.287 or later.